An operations director at a logistics firm owns the company's Claude Team plan. Her dispatchers want Claude to carry out whole tasks for them, such as opening carrier websites and working through files, and she wonders whether that is riskier than asking questions in a chat window.

The product in question is Cowork. On Team and Enterprise plans, including organizations where Chat and Cowork still appear as separate options, Cowork carries unique risks for two reasons: it is agentic, meaning Claude takes actions to complete a task, and it has internet access. Prompt injection attacks, in which outside content tries to steer Claude with planted instructions, are one of those risks.

Cowork is on by default, except in organizations that have enabled HIPAA. As an Owner, she can change that in **Organization settings > Cowork** with **Enable for your organization**, which applies to the whole organization.